A game-modding platform runs one agent for two jobs. Renaming an item usually needs a single check with the stronger model, while porting a full mod brings it back five or six times. The developer wonders whether reusing context between those checks should be switched on everywhere.

It should not be a blanket setting. The agent pairs Claude Sonnet 5.6, the executor that does the work, with Claude Fable 5.2 via the advisor tool (`advisor_20260301`, beta header `advisor-tool-2026-03-01` on the Messages API). The tool has a `caching` option, and the threshold for enabling it is three advisor calls: turn it on only for conversations expected to reach three or more.

Porting sessions therefore get `caching`, and rename sessions go without it. The deciding number is expected advisor calls per conversation, so estimate it for each job type.